Halfway through drafting a launch plan with Claude, Tomás, a marketing coordinator, remembers that one of the tasks was already set up last month by a colleague. He would rather not switch windows, hunt for it, copy its details back and then return later to change it.

The Astravue App for Claude removes that round trip. It gives him access to his Astravue workspace directly from Claude, where he can search, create and update tasks, projects and spaces. Tomás can ask Claude to search for the existing task, update it to reflect the new plan, and create the tasks that are still missing. If the launch needs its own project or space in Astravue, he can create that from the same conversation.